The support-desk example plan in Anthropic's single-agent-loop-kit repository, dated 2026-10-08, tracks every change on its worklist as a numbered variant: `v1`, `v2` and so on. A variant is one changed version of the support system. Each is compared with the last variant that was kept, which is not necessarily the one just before it in number. The plan's rule for a change that is undone reads: "A reverted variant keeps its number and is skipped."